`tres-asset-balance-validation` is the sub-skill invoked at Step 3, Validate Balances, of `tres-onboarding`, the full entity onboarding skill in the TRES Finance plugin for Claude Code. It compares the balances held in TRES against DeBank for EVM wallets and generates a discrepancy report. The onboarding skill tells Claude to review any issues in that report with the user before moving on to reconciliation. An entity with no EVM wallets can skip Step 3.